Before blocking out a whole day to analyze survey results with Claude, a market researcher named Owen wants to know whether his new subscription will stop him midway. He is on the Claude Ultra plan, where the five-hour limit is lifted only for verified accounts, and he isn't sure which kind he has.

He can find out in his settings. Owen goes to Settings > Usage and looks for a bar labeled Current session. If no Current session bar appears, his account is verified and has no five-hour limit.

If the bar is there, he should plan for the temporary limit that applies to Ultra accounts not yet verified. There's nothing for him to submit: Anthropic verifies Ultra accounts automatically, using factors like account and payment history, and lifts the temporary limit once that is done. His weekly limits apply in either case.